The SpendLimitIncreaseRequest object in the Claude Enterprise Admin API represents a member's request for a higher usage credit limit. Its `type` is `"spend_limit_increase_request"`, its `id` is prefixed `slir_`, and `created_at` is the submission time. `status` is `pending`, `approved` or `denied`, while `resolved_at` and `resolved_by` stay `null` until a decision. `actor` is the `user_actor` who submitted it. `spend_summary` shows the requester's live effective limit and period-to-date spend while pending, may be `null` if it couldn't be computed, and is always `null` after resolution. The API is in public beta for Enterprise plans with usage credits enabled.